**Q: I'm new to designing for Claude. My MCP App has a summary, a big breakdown table, and several detail panels. Should I show everything up front so users don't miss anything?**

No, reveal complexity progressively, which means showing more only when users need it. An MCP App is an interactive interface within Claude's conversation, and it can appear as an inline card in the conversation or in fullscreen mode. Those two modes give you a natural split: the inline card might show a summary, and fullscreen mode can offer the detailed view. In your case, put the summary on the inline card and save the breakdown table and detail panels for fullscreen, where users who want that depth can find them.